**Q: Does the product-legal launch review jump straight into its legal checklist?**

It doesn't. The launch-review skill from Anthropic's claude-for-legal repository puts a step called "Understand what's launching" ahead of the checklist, in which Claude is told to answer four questions in plain English. The first is what the thing does. The second is who uses it: existing users, new users or a new segment. The third separates what is new from what is an extension of something already reviewed. The fourth asks whether the launch brings any new data, new vendors, new claims or new jurisdictions. The category-by-category walk through the team's review framework comes after those answers.